**Q: Newbie question. How does Claude's Models API decide the value of the plain `server_tools.supported` flag?**

Think of it as an "either one" test over two tools. The `server_tools` capability covers web search and code execution, and `server_tools.supported` is `true` when the model accepts at least one of them. A model taking only code execution would qualify, and so would a model taking only web search. To learn which of the two you have, read `server_tools.web_search.supported` and `server_tools.code_execution.supported` separately.

The flag tells you nothing about other server tools. Web fetch, for example, falls outside `server_tools`, so neither `true` nor `false` here indicates whether a model accepts it.